**Which role wins when a member has several on the Security posture page?**

*One teammate gets Can view from one custom role and Can manage from another. Which counts? Also, does a role in our parent organization carry over?*

**Can manage** counts. For the Security posture page in claude.ai, go down this list and take the first entry that fits the member:

1. **Owner**, **Primary owner**, or a custom role with **Owner access**
2. **Can manage**
3. **Can view**

A member who matches no entry cannot see the page at all.

A role in the parent organization does not carry over. Whichever role supplies the access, the member has to hold it in your organization itself.